A controller keeps two nearly identical prompts for preparing the month-end package, one per region, and attaches the same close playbook to each. Whenever the process changes, one copy falls behind.

One skill in a Claude plugin replaces both prompts. A skill is a piece of knowledge or a workflow that shapes how Claude works, and it can accept inputs. With a custom skill named `/close-package`, the region becomes the input:

```
/close-package North America
/close-package Europe
```

Both commands run the same process with different scope. The playbook no longer needs attaching by hand either, because skills can carry supporting reference documents, such as playbooks, compliance frameworks or pricing matrices, and Claude loads them when they are relevant. Plugins, the groups of files that package such skills, are available on the Pro, Max, Ultra, Team and Enterprise plans.